An async call, on the Claude Messages API, leaves the conversation with the user free to continue. Such a call is one whose first result has `status: "running"` and whose outcome the application sends later. In the time between those two results, Claude can tell the user what's happening and can answer the user's next message. It can also call the application's other tools during that period.